**Two of us have personal keys on Claude Platform. Will they be able to do the same things against the Admin API?**

Not necessarily. A personal key carries the permissions of the account it is linked to, so the answer depends on what each of your accounts is allowed to do. Service account keys follow the same rule.

Scope matters first: the Admin API, which manages members, workspaces, invites and API keys, accepts a personal or service account key only when it is scoped to the organization. Send it in `x-api-key` or `authorization: Bearer`.

Some endpoints stay closed to these keys. Service accounts, federation issuers and federation rules take only an `org:admin` access token, and by default so do sensitive actions in a Claude Console organization, such as inviting a member.